**Worked example: a profile with a dotfiles directory under srt on Windows**

Suppose a developer runs `srt-win profile grant`, the command of Anthropic Sandbox Runtime's Windows (alpha) support that lets sandboxed commands read selected profile directories. In this profile `.ssh` is a junction pointing into a `dotfiles` directory.

1. **Denies come first.** Protected paths, which hold credentials, keys or tokens, receive their deny before any grant is written, and the commonest of those directories are created empty if missing. The protected list also covers files such as `.git-credentials`, `.netrc`, `_netrc`, `.pypirc`, `.vault-token`, `.terraformrc`, `.config\git\credentials`, cargo's `credentials` and `credentials.toml`, and Gradle's `enterprise\keys.properties` and `develocity\keys.properties`, as well as the feed sign-in caches `.IdentityService` and `MicrosoftCredentialProvider` in `%LOCALAPPDATA%`.
2. **The exclusion follows the link.** Nothing is granted through or written on a junction or symbolic link. Because `.ssh` is an excluded name and its target lies inside the profile, the target is excluded in its place and recorded with the grant at its real location. Had the link led to a network share, it would have been reported and not followed.
3. **One directory cannot be opened.** It was meant to become readable, but its access list cannot be written. The report marks it `notGranted`, and it stays unreadable. If its children are granted one by one, nothing beneath it is granted either.
4. **A session asks for more.** Read access to a protected path, to its contents or to a directory above it cannot be granted. A directory inside `%LOCALAPPDATA%\Temp` can be, with `filesystem.allowRead` or `allowWrite`, since `Temp` is ungranted but carries no deny. A grant of `Temp` itself, or of anything above it, is refused.